**"couldn't be resolved to a real location" (Claude Code message)**

```text
packages/app couldn't be resolved to a real location, so its skills, commands, and agents weren't loaded. Check that it is a directory inside the working directory and try again.
```

Claude Code shows this message when `/add-dir` was run for a subdirectory of the working directory and the subdirectory's real location couldn't be resolved. None of that directory's `.claude/` content was loaded. File access is unaffected. To fix it, check that the path names a real directory inside the working directory, then run `/add-dir` again.